Cursor pagination on the Claude API's list endpoints exists in two schemes. In the first, used by many endpoints, the client sends a `page` query parameter and the response supplies `next_page`, the cursor for the following page. In the second, the client sends `after_id` or `before_id`, and the response carries `has_more`, `first_id`, and `last_id` in place of `next_page`. The Message Batches API, the Models API, and several Admin API endpoints follow this second scheme. An endpoint's reference page lists the exact pagination fields that it uses.